# Worked Example: Restyling One Slide with brand-guidelines

Suppose a slide has a dark background, a 32pt title, a 24pt subtitle, a paragraph of body text and three rectangles with no text in them. The brand-guidelines skill from Anthropic's anthropics/skills repository on GitHub has a rule for each of these elements. Assume that the Poppins and Lora fonts are installed.

**Fonts.** The heading threshold in the skill is 24pt and larger. The 32pt title clears it and the 24pt subtitle meets it, so both are set in Poppins. The paragraph is body text and is set in Lora.

**Text color.** The skill selects text color based on the background. Its list of main colors shows which role each one plays:

| Color | Hex | Role |
|---|---|---|
| Dark | `#141413` | Primary text and dark backgrounds |
| Light | `#faf9f5` | Light backgrounds and text on dark |
| Mid Gray | `#b0aea5` | Secondary elements |
| Light Gray | `#e8e6dc` | Subtle backgrounds |

On this dark slide, the color listed for text on dark is Light, `#faf9f5`. On a light slide, the color listed for primary text is Dark, `#141413`.

**Structure.** The skill preserves text hierarchy and formatting, so the title still ranks above the subtitle, and the subtitle still ranks above the paragraph.

**Shapes.** The rectangles are non-text shapes, which the skill fills with accent colors rather than main colors. It cycles through orange, blue and green, so the three rectangles take three different accents. The stated aim is to maintain visual interest while staying on-brand.